Ingrid is tidying her workstation and wants to know where her Claude Code add-ons ended up. Some she installed from the command line, and others arrived from her claude.ai account.

These are plugins, and Claude Code keeps them in `~/.claude/plugins`. That directory holds cloned marketplaces, installed plugin versions, per-plugin data, and `installed_plugins.json`, the record of what is installed. Plugins synced from a claude.ai account download into their own subdirectory, `~/.claude/plugins/synced/`.

The directory is managed by `claude plugin` commands, so those are the tool Ingrid should reach for when changing her installs. Not every plugin is stored there as a copy. One installed from a marketplace `command` source in link mode is stored as links, and one listed by relative path in a locally added marketplace loads from its source directory.